A developer building a release assistant for a monorepo wrote code that reads only the first tool request in each reply from Claude. It worked until a user asked for a list of packages and a test run in the same message. One of the two jobs never happened.

The cause is parallel tool use: Claude can call several tools in a single Messages API response, and some of those calls can go to async tools. An async tool is slow work that the application runs in the background. The application answers its call with a running result and sends the final output later as a late result.

The loop therefore has to go through every `tool_use` block in the response. It answers a quick tool such as `list_packages` right away, and it starts a slow tool such as `run_tests` in the background. Async tools work only on models that support them.